A museum's archive browser needs a first check on the shell commands Claude proposes before the server executes them. With the Claude API's bash tool (`bash_20250124`), such checks are application code. This Python validator tokenizes with `shlex.split`:

```python
import shlex

ALLOWED_COMMANDS = {"ls", "cat", "echo", "pwd", "grep", "find", "wc", "head", "tail"}
SHELL_OPERATORS = {"&&", "||", "|", ";", "&", ">", "<", ">>"}


def validate_command(command):
    try:
        tokens = shlex.split(command)
    except ValueError:
        return False, "Could not parse command"

    if not tokens:
        return False, "Empty command"

    executable = tokens[0]
    if executable not in ALLOWED_COMMANDS:
        return False, f"Command '{executable}' is not in the allowlist"

    for token in tokens[1:]:
        if token in SHELL_OPERATORS or token.startswith(("$", "`")):
            return False, f"Shell operator '{token}' is not allowed"

    return True, None
```

It refuses unparseable or empty input, a first token outside the allowlist, and later tokens that are operators or begin with `$` or a backtick. An operator glued to a word slips through: in `cat data.txt|grep x`, the tokenizer keeps `data.txt|grep` as one token. The function is therefore not an enforcement boundary, and the session still belongs in a container or virtual machine.